**`CLAUDE_CODE_ENABLE_TASKS` in Claude Code**

`CLAUDE_CODE_ENABLE_TASKS` is an environment variable that Claude Code 2.1.19 added on January 23, 2026. Setting it to `false` kept the old task system running temporarily. The variable followed the new task management system, which had arrived one day earlier in Claude Code 2.1.16 (January 22, 2026) with new capabilities such as dependency tracking.

```
CLAUDE_CODE_ENABLE_TASKS=false
```